**What Anthropic launched in Europe in May 2024 and Canada in June 2024**

Europe in May 2024, then Canada a month later in June: that was the sequence of two regional launches by Anthropic, as recorded in the reference answers of the Claude Cookbook's retrieval augmented generation guide (July 2, 2024). The products that arrived in both places, in that order, were Claude.ai and the Claude iOS app.